Snapshot pairs are before/after copies of edited files that the claude-api skill's eval report uses for its cumulative vs-baseline diff. Each edited file gets one pair: `<name>.before.<ext>` for the before version and `<name>.<ext>` for the after version. Both are dropped into the non-baseline variant directory, such as `v1` or `v2`, of the Claude app eval. A variant without them has no cumulative diff, and no error is raised.